**Questions and answers on Claude API Message Batches: cancellation, results and deletion**

In the Claude API, a Message Batch is a batch of Message creation requests sent with `POST /v1/messages/batches`. In the paths below, `{message_batch_id}` stands for the identifier of one batch.

**Does every request in a batch stop the moment cancellation begins?**

Not necessarily. Once cancellation is initiated, the Message Batch enters a `canceling` state. At that time the system may complete any in-progress, non-interruptible requests before it finalizes the cancellation.

**How are a batch's results delivered?**

They arrive as a streamed `.jsonl` file from the Retrieve Message Batch results endpoint, a `GET` request to the batch's path followed by `/results`:

```http
GET /v1/messages/batches/{message_batch_id}/results
```

The response from the Retrieve a Message Batch endpoint, `GET /v1/messages/batches/{message_batch_id}`, has a `results_url` field, and a request to that field's URL accesses the batch's results.

**Which call deletes a batch?**

The Delete a Message Batch endpoint does that job:

```http
DELETE /v1/messages/batches/{message_batch_id}
```

**Why do the delete and retrieve paths look the same?**

Both address a single batch at `/v1/messages/batches/{message_batch_id}`, and the HTTP method tells them apart. With `GET`, the request retrieves the Message Batch and can be repeated to poll for completion. With `DELETE`, the request deletes the Message Batch.